The Dext connector for Claude requires a Dext practice account. Its listing on the Claude marketplace also makes a compliance statement, "GDPR and ISO compliant", and refers readers to trust.dext.com for more. The connector is a read-only integration that lets accounting and bookkeeping firms ask Claude questions about their practice data.